**Q: How big is the Claude for Manufacturing plugin? How many skills does it ship with, and what are the "contracts" it mentions?**

Version 1.0.3 of Claude for Manufacturing has 17 skills, split into 12 atomic skills and 5 chains. The morning plant pulse, which produces the morning production report, is Chain 3, for example. The same version has 11 contracts. These cover the handoffs between skills, along with the records that the dashboards and the plant setup keep. In the plugin's files, the skills are in `skills/` and the contracts are in `shared/contracts/`.